A company that keeps its training, operations, and performance data in Trainual can make that data searchable from Claude. The connection comes from a plugin on the Claude marketplace, and each person's access through it follows the permissions that the person has in Trainual. The plugin carries the same name as the product that it connects: Trainual.